Marco administers Claude for a mid-sized architecture firm. He tried registering the company's new gateway, got a failure, and has been rereading the error text for a clue about which step broke.

The text can't give him one. In Claude Tag's **Federated agent access**, the **Connect a gateway** dialog shows the same message, "The check didn't pass", however the connection check fails. That check sends two test requests: one with a token whose subject isn't Marco's organization, which the gateway must reject, and one with a token for his **Control subject**, which it must accept. The message never identifies which of the two went wrong, so he has to work through the possible causes, fix the gateway, and run the check again.

He has nothing to clean up first. Because the address was new, the failed attempt registered nothing.